**NexCode and MIRA compared: two T-Mobile systems that use Claude**

Anthropic's December 17, 2026 article on T-Mobile describes two systems that use Claude at different points in the life of software. NexCode is used to build and review software, and MIRA is used to investigate problems that customers encounter.

| | NexCode | MIRA |
|---|---|---|
| What it is | T-Mobile's in-house AI development platform | T-Mobile's AI-powered system for investigating customer issues |
| Starting point | Product requirements and designs | A customer issue |
| What Claude does | Helps produce code that follows T-Mobile's standards, plus unit tests that check each piece works as intended | Powers agents that search systems and code for the root cause, find the error, and write a proposed fix |
| Review | Claude reviews new code as it is written, to catch problems before customers see them | The fix goes to the developer who owns the code, and an engineer reviews and approves it before it ships |

The reported results differ in kind. After rolling out NexCode, T-Mobile doubled the speed at which it delivers new features in T-Life, the app customers use to manage wireless service and access benefits. It also doubled its app software release cadence, and 70% of critical issues were being caught at the first level of review, ahead of customers seeing them.

For MIRA, the article's figure applies to straightforward API failures, where the time to find the root cause fell by more than half. Because investigation takes less time and effort, engineers can address more issues, among them problems that affect only a small number of people and might otherwise be difficult to prioritize or diagnose.